**A colleague said stateless MCP is "pay as you go". Does that mean requests get billed?**

No, the phrase is not about money. In SEP-2575, the Model Context Protocol (MCP) proposal created on 2025-06-18, "pay as you go" described a model for protocol complexity and state. The cost being paid is overhead. Under the model, simple, stateless features are what you get by default. The overhead of stateful, long-lived connections comes in only for cases where that functionality is actually required. This reversed the arrangement MCP had at the time, in which the mandatory initialization handshake established session state that persisted for the duration of the connection.